**Taking over distribution of Claude Desktop on 3P builds**

An IT team that wants to hand out each new build of Claude Desktop on third-party (3P) itself has to stop the app's default behavior, which is to check Anthropic's update feed and download what it finds. Two limits apply. Linux devices can still receive new versions through `apt`, and although local Code sessions lose automatic plugin updates, a user can bring them back with Claude Code's `FORCE_AUTOUPDATE_PLUGINS` variable. Redistributing every new build then becomes the team's job. The managed-configuration key is `disableAutoUpdates`, changed from `false` to `true`.